# Before and after: a nightly batch job changes MCP connector versions

A nightly job submits requests to `claude-opus-5-6` through the Message Batches API. Each request lists a remote Model Context Protocol (MCP) server in `mcp_servers`, which batches accept; MCP tool calls there cost the same as in regular Messages API requests. The job still uses the MCP connector (a beta feature) with the header `mcp-client-2025-04-04`, which is deprecated.

**Old MCP fields.** The tool settings are nested inside the server definition:

```json
{
  "mcp_servers": [
    {
      "type": "url",
      "url": "https://mcp.example.com/sse",
      "name": "example-mcp",
      "authorization_token": "YOUR_TOKEN",
      "tool_configuration": {
        "enabled": true,
        "allowed_tools": ["tool1", "tool2"]
      }
    }
  ]
}
```

**Edit one.** Replace the beta header with `mcp-client-2025-11-20`.

**Edit two.** Delete `tool_configuration` from the server and express the same rules as an MCPToolset object, an entry of type `mcp_toolset` in the `tools` array:

```json
{
  "mcp_servers": [
    {
      "type": "url",
      "url": "https://mcp.example.com/sse",
      "name": "example-mcp",
      "authorization_token": "YOUR_TOKEN"
    }
  ],
  "tools": [
    {
      "type": "mcp_toolset",
      "mcp_server_name": "example-mcp",
      "default_config": { "enabled": false },
      "configs": {
        "tool1": { "enabled": true },
        "tool2": { "enabled": true }
      }
    }
  ]
}
```

The value of `mcp_server_name` repeats the server's `name`. The old `allowed_tools` list becomes two pieces: `default_config.enabled: false` disables tools by default, and `configs` enables the chosen ones. A server that previously had no `tool_configuration`, meaning all tools were enabled, maps to an MCPToolset with neither `default_config` nor `configs`.

This job needed only an allowlist, but the toolset pattern in `mcp-client-2025-11-20` is more flexible than the old one: it supports allowlisting, denylisting, and per-tool configuration.